A hotel group's PHP concierge chat sends its traffic through a shared proxy that wants its own bearer token, while the Claude API behind the proxy needs an API key. The developer used to hand both secrets to the client constructor, and earlier versions of the Anthropic PHP SDK sent each in its own header. In v1, the release for API version `2026-10-21`, passing both throws `\InvalidArgumentException`.

The two-secret setup is still possible. The proxy's token goes in as the client's single credential:

```php
$client = new Client(authToken: $token);
```

The API key is then added as an `X-Api-Key` header in a middleware, one that makes no `withoutHeader` call. A final step belongs to the proxy: it should remove its `Authorization` header before it forwards the request, because the Claude API expects one credential for each request.